**Does `tool_choice` of `none` mean zero tool overhead on the Claude API?**

Only when you also provide no `tools`. In that case, a tool choice of `none` uses 0 additional system prompt tokens. The per-model counts for the tool use system prompt, which the API automatically adds to enable tool use, assume that the request supplies at least one tool. If you pass a tool and set the choice to `none`, you get the same count as with `auto`. On Claude Sonnet 5, for instance, that is 354 tokens, and on Claude Opus 4.8 it is 290 tokens.